# Code review: a deploy handler that can leave a call open

This Python handler belongs to a client for async tools in Claude Managed Agents (beta). It runs on a background thread, and `run_deploy` is the team's own deployment code. The submitted version was:

```python
def deploy(call_id, tool_input):
    text = run_deploy(tool_input)
    client.beta.sessions.events.send(
        session_id,
        events=[{
            "type": "user.custom_tool_result",
            "custom_tool_use_id": call_id,
            "content": [{"type": "text", "text": text}],
        }],
    )
```

**Blocking issue.** If `run_deploy` raises, the send never happens. A custom tool call remains open until it receives a result, so a failure must be reported as a result too. The stream loop in this client keeps reading whenever `session.status_idle` carries the stop reason `requires_action`, which means a call waits on the client. With no result ever sent, that wait is not resolved.

**Requested change.** Catch the exception, describe it in the text, and set `is_error`:

```python
def deploy(call_id: str, tool_input: dict[str, object]) -> None:
    try:
        text, is_error = run_deploy(tool_input), False
    except Exception as error:
        text, is_error = f"Deploy failed: {error}", True
    client.beta.sessions.events.send(
        session_id,
        events=[
            {
                "type": "user.custom_tool_result",
                "custom_tool_use_id": call_id,
                "content": [{"type": "text", "text": text}],
                "is_error": is_error,
            },
        ],
    )
```

**Approved as is.** The call site passes the right values. An `agent.custom_tool_use` event holds the call's `name`, `id` and `input`, and the client starts the work with:

```python
threading.Thread(target=deploy, args=(event.id, event.input)).start()
```

So `call_id` is the event's `id`, which is exactly what `custom_tool_use_id` expects.